An angel investor hesitates over a team in which only one of three people is a trained engineer, and he asks whether such a group can win serious customers quickly. Vulcan Technologies, a YC S25 startup working on regulatory complexity, had exactly that makeup. In Anthropic's November 2025 article on YC startups, CEO Tanner Jones credited Claude Code as a major component of the company's success and said: "In four months, with three founders, only one of whom was properly technical, we secured state and federal government contracts and raised an $11m seed round from some of the top VCs. None of this would have been possible without Anthropic's unbelievable tools." The "properly technical" member was CTO Christopher Minge. The timeline, the amount and the credit given to the tools are Jones's own account.